**Q: If someone is already presenting when my capture code gets set up, I'm guessing I should check for that myself rather than wait on the share listener. Is that right?**

Yes, and the Windows Meeting SDK screen share capture example in the partner-built Zoom plugin for Claude (anthropics/knowledge-work-plugins) makes that check explicitly. After registering its share event listener with `SetEvent()`, it calls its helper `getSharingUserId()`, which returns the first user ID from the share controller's `GetViewableSharingUserList()`, or 0 when nobody is sharing. If the returned ID is not 0, the example calls `startShareCapture()` immediately.

```cpp
g_shareController->SetEvent(g_shareEventListener);

// Check if someone is already sharing
unsigned int sharingUser = getSharingUserId();
if (sharingUser != 0) {
    startShareCapture();
}
```